**Shift handover: `v1beta1` move in progress, one environment left**

Here is where I stopped on our self-hosted Claude Managed Agents cluster on Google Kubernetes Engine (GKE). We are moving the sandboxes from the Agent Sandbox add-on's `v1alpha1` API to `v1beta1`.

*Done.* After the cluster upgrade I ran the readiness query, which names each of the four types with its version:

```bash
kubectl -n cma get sandboxes.v1beta1.agents.x-k8s.io,sandboxclaims.v1beta1.extensions.agents.x-k8s.io,sandboxtemplates.v1beta1.extensions.agents.x-k8s.io,sandboxwarmpools.v1beta1.extensions.agents.x-k8s.io
```

It gave a `conversion webhook` error at first. In the first few minutes that calls for a retry, and I continued as soon as it returned no error. The first environment is switched.

*Yours.* The environment in namespace `cma` is still on the old API. Open its `cma-values.yaml`, take out `gke.sandboxAPIVersion` if it is there, and confirm that any `image.tag` or `image.references` matches the server's release. The server already runs the latest release, that release's images are pushed, and its archive is extracted on the shared host. From the archive's top directory, run these in order, with the warm pools deleted before Helm touches the chart:

```bash
kubectl -n cma delete sandboxwarmpools --all
helm upgrade cma kubernetes/chart --namespace cma -f cma-values.yaml --wait
kubectl -n cma rollout restart deployment
```

Add whatever `--set` options or extra values files that environment normally uses. My upgrade of the first environment failed with a conflict on `.spec.replicas` and nothing else, so I reran all three commands with `--force-conflicts` on `helm upgrade`. Use the flag only if that conflict is your sole error.

*Not yet.* Leave `storedVersions` on the custom resource definitions alone. It changes only after the empty-patch loop (`kubectl patch` with `--type=merge -p '{}'` on every Agent Sandbox object) prints `patched (no change)` at the end of every line. If a patch is refused, fix the cause and loop again. Kubernetes won't check this for you.